**How to queue a user's text while a Claude server-side call is still open**

A chat application on the Claude Messages API uses async tools: it answers a slow custom tool call with a `tool_result` whose `status` is `"running"` and sends the outcome later as a late result. Async tools need no beta header of their own. The same requests also include a server tool or the MCP connector, and the user may type at any moment. These steps decide when that text can be sent.

**1. Look for open calls.** A `server_tool_use` or `mcp_tool_use` block is open when no later block in the same response carries its `id` as `tool_use_id`. The API runs it on the next request. This Python helper takes the response's content blocks as dictionaries:

```python
def open_calls(blocks):
    found = []
    for i, block in enumerate(blocks):
        if block["type"] in ("server_tool_use", "mcp_tool_use"):
            later = {b.get("tool_use_id") for b in blocks[i + 1:]}
            if block["id"] not in later:
                found.append(block["id"])
    return found
```

**2. Queue the text.** As long as a server tool call, an MCP connector call, or a run of Claude's code (programmatic tool calling) is unfinished, a `user` message may hold `tool_result` blocks and nothing else. The helper detects only the first two kinds.

**3. Send nothing new on a pause.** If a call is open and `stop_reason` is `pause_turn`, return the response in `messages` with no `user` message behind it. A late result that became ready should wait for the next response that isn't paused. The API would accept it now, but Claude, which is `claude-opus-5-6` in this application, might read it as text in the other tool's output, tell the user, and wait.

**4. Release the text.** Send the queued message once a response leaves none of the three kinds of work unfinished.